# Worked Example: Letting the Claude Code GitHub Action Debug a Failing CI Run

A maintainer wants to tag @claude on a pull request and get help with failing GitHub Actions checks. The Claude Code GitHub Action can access workflow runs, job logs and test results on the PR where Claude is tagged, once the workflow is set up for it.

**Step 1: set the workflow permissions.** Reading CI results takes `actions: read`. This maintainer uses the default GitHub App authentication, so `id-token: write` is required too; the Claude GitHub app cannot function without the OIDC token, and omitting the line leads to OIDC authentication errors.

```yaml
permissions:
  contents: write
  pull-requests: write
  issues: write
  actions: read
  id-token: write
```

A team that prefers not to use the GitHub app can instead give the action a `github_token` input for Claude to operate with.

**Step 2: configure the action.** The same permission goes in the `additional_permissions` input:

```yaml
- uses: anthropics/claude-code-action@v1
  with:
    additional_permissions: |
      actions: read
```

With both steps done, Claude can analyze CI failures and help debug workflow issues.

**Step 3: write the request.** The maintainer's comment can also tell Claude to run tests locally before committing. That instruction is unavailable on pull requests whose author lacks write access. If the PR came from a fork, it would need `allow_fork_prs: "true"`.

**Afterwards.** Suppose the maintainer later asks for a new pull request. The action doesn't create PRs by default. It pushes commits to a branch and links to a pre-filled PR submission page, which keeps branch protection rules in force and leaves the final decision with the maintainer.